A front-end developer moved a dashboard prototype from claude.ai/design last week and chose to skip some files to get it through. Now part of it seems missing, and he hopes to send the skipped files over.

Files left behind when a standalone Claude Design project moves to Claude can't be moved later. To see which ones were skipped, he opens the moved project in Claude and looks under "Left out" in its "Move report." The files themselves remain in the read-only standalone copy, and they are deleted some time after the standalone version closes. They are included when the project is downloaded as a .zip file, so he should download it from the standalone version before it closes on December 14, 2026.